**Can I break Claude Code token usage down by subagent or MCP server, or does the token metric only give totals?**

You can break it down. Claude Code's OpenTelemetry token counter, `claude_code.token.usage`, is incremented for the same requests as the cost counter, `claude_code.cost.usage`. On top of the standard attributes it carries `type`, `model`, `query_source` (the category of subsystem that issued the request), `effort`, and `speed`, which is `"fast"` when the request used fast mode and absent otherwise.

For attribution, group by `agent.name`, `skill.name`, `plugin.name`, `marketplace.name`, `mcp_server.name` or `mcp_tool.name`. These follow the cost counter's definitions and redaction, so some names can appear as `"custom"` or `"third-party"`. Setting `OTEL_LOG_TOOL_DETAILS=1` restores the real names, although `marketplace.name` is emitted only for official-marketplace plugins even then.